**A title line that switched off every setting**

Sofia, a frontend developer, likes her Markdown files to begin with a heading. She added `# Component generator` at the top of her Claude Code skill's `SKILL.md`, above the block of settings. Since then none of the settings seem to apply.

The position of the first marker is the cause. A skill's frontmatter is the YAML block between `---` markers, and the opening `---` must be on the file's first line. Otherwise Claude Code treats the whole file, `---` markers included, as skill content, so her fields became ordinary text. The fix is to move the heading below the closing marker:

```yaml
---
name: component-generator
description: Generate a new UI component
disable-model-invocation: true
---

# Component generator

1. Create the component file
2. Add a test file
```